**"The path to an AI-native SDLC" on keeping existing tracking tools**

"The path to an AI-native SDLC: where and how to start" is an Anthropic article by Louis Claxton, Reshmi Krishna and Bernard Park, dated December 17, 2026. SDLC stands for software development lifecycle. One question it takes up is whether a team that already tracks work in other tools must move everything to markdown in git. Its answer is no: current tools and markdown can be used together. The team picks one source of truth for each artifact, such as a spec or a ticket, and links the two copies. The first link to add runs from each record to its commit.